**Q: Is there any way to keep my recent turns after summarizing and still be append-only on the Claude API? I'm new to this and everything I try breaks the thinking.**

There is, through the `compact-2026-09-04` beta, which provides on-demand compaction. On preserved-thinking models such as Claude Haiku 5.5 or Sonnet 5.5+, thinking blocks stay valid only when nothing already sent is changed. Keep-tail compaction (summary plus newest turns verbatim) and background compaction (summary swapped in later) both break that rule when done purely client-side, and the beta gives them an append-only form.

Treat it as one more scheme to measure. First run your existing scheme on frozen eval inputs with `drop_block` set, so failing blocks are dropped and recorded. That result is the before number. Then measure the beta form the same way and compare.